The Railway connector lets Claude publish self-contained artifacts to a public URL through Railway Functions. Its Claude marketplace listing says that this takes seconds. The listing names three examples of such artifacts: a static page, a React component, and a diagram. Among the connector's 16 tools is one called deploy-artifact. Publishing sits alongside other actions available to Claude, such as creating projects and redeploying services.